`thinking.block_binding` is one of the settings that a resuming request may change in Resumable Messages, a beta feature of the Claude Messages API, but the permission has a condition. Editing a field like this one can alter which blocks Claude sees. When that happens and the resumption token came from a stop at `max_tokens` or at the server timeout, the API answers the resuming request with `resumption_request_changed`.